# Two engineers plan a multi-agent build on Claude Fable 5.2

**Ines:** I want Claude Fable 5.2 at the top, planning and assigning work to other models. Is that a reasonable role for it?

**Tomas:** Early testers had good results using it as planner and orchestrator. Delegation can speed up anything that runs well in parallel. Look at which model the subagents use by default, though, because they can be a large part of the session's cost.

**Ines:** How many subagents should I expect?

**Tomas:** That varies with the harness and the tasks. In Anthropic's testing it rarely started one on short tasks with a minimal subagent tool, and it delegated readily in an agentic coding product whose prompts invite that. Effort matters too. At higher levels such as `xhigh` and `max`, in an agentic coding product, Anthropic saw it start subagents to review its own work. Claude Fable 5.1 didn't do that on the same tasks.

**Ines:** Suppose it starts too many.

**Tomas:** Review any lines in the system prompt, skills, or agent files that tell it to delegate. After that, say more in the tool description about what a subagent costs in our harness, and test it. At `high` effort, Anthropic found that a longer description centered on cost roughly halved the subagent count relative to a shorter one.

**Ines:** Any risk that comes from having several agents share notes?

**Tomas:** Caution builds up. Memory, notes, and instruction files carry cautious rules forward from past sessions, and Claude Fable 5.2 follows them closely enough to ask for approvals it doesn't need. Anthropic's early testing saw that mostly when several agents worked together, which is our design. We should clear outdated instructions from their context and keep our own confirmation step for risky or irreversible actions.